Kwame runs a third-party (3P) deployment of Claude Desktop for a marketing agency, and two complaints keep reaching him. The agency's plugin automation fires in Cowork but never in Chat. And writers who spend all day in Chat must switch modes every morning, because the app starts them in Cowork.

Claude Desktop v1.52386.0 (2026-09-10) addressed both complaints for 3P deployments, so Kwame's fix is to update devices to that version or later. The release changed hooks from organization plugins to run in Chat as well, as they do in Cowork. It also changed app launch to open the home composer, the message box on the home screen, on the last-used Chat or Cowork mode instead of always opening Cowork first. Kwame should expect the agency's hooks to start firing in Chat after the update.